**Could someone show what a multi-step turn from Claude's browser tool looks like, say for a site search?**

With `browser_toolset_20260801` on the Claude API, one assistant turn can hold three `tool_use` blocks (IDs omitted):

```json
[
  { "type": "tool_use", "name": "left_click", "toolset_name": "browser",
    "input": { "target": { "type": "ref", "ref": "ref_3" } } },
  { "type": "tool_use", "name": "type", "toolset_name": "browser",
    "input": { "text": "install" } },
  { "type": "tool_use", "name": "key", "toolset_name": "browser",
    "input": { "text": "Enter" } }
]
```

Run them in order, then send one `user` message with three `tool_result` blocks. Each echoes `toolset_name` and holds a brief acknowledgment such as `Clicked element ref_3.` Since Enter loads a results page, the `key` result also includes a `browser_state` block reporting the tab's updated URL.